**Can't I just give Claude this month's new data and see if the analysis looks reasonable?**

That won't tell you whether the analysis is correct, because you have nothing to check it against. The testing approach in Claude Academy's Claude 101 course uses a test case with two parts: the raw data as it was before you analyzed it, and the results you already reached without AI. The raw data is what you give the AI. Your earlier results supply the right answers, which you need in order to judge whether the AI can arrive at them. In the course's example, a program director named Rio uses last quarter's messy data together with his own finished analysis of it.